Someone asks how much Claude your organization used and what it cost, and you want to pull the answer by API. In a Claude Console (Claude Platform) organization, the reports come through the Usage and Cost Analytics API. A Claude Enterprise (claude.ai) organization can use that API too, and it has a second option in the Claude Enterprise Analytics API.